The finance team's Windows PCs at a regional hospital network are tightly locked down. Gideon, the desktop engineer, provisioned the Claude `.msix` package on them, and analysts now report that the app opens but its workspace is blocked. The same package behaves normally on his less restricted test PC.

These machines run Claude Desktop on third-party (3P): standard Claude Desktop plus a managed configuration that activates third-party inference mode. In this product, Windows security policy can block the workspace, and a troubleshooting guide titled "Windows security policy blocks the workspace" covers that symptom. A separate guide handles the case in which the workspace or Claude CLI fails to download, so Gideon should match the symptom first.

He can also gather details for his Anthropic representative: in Claude Desktop on an affected PC, he chooses **Help → Troubleshooting → Generate Diagnostic Report**, then **Export to file**.